At an online training company, Hana notices that her processing service begins working on Zoom media before Zoom has said the stream is underway. She is not sure whether this early start is harmless or a real bug.

According to the RTMS 5-Minute Preflight Runbook in the partner-built Zoom plugin of anthropics/knowledge-work-plugins, it is a bug. Zoom RTMS is backend-first media ingestion, and processing should begin only after one of three lifecycle start events arrives:

```
meeting.rtms_started
webinar.rtms_started
session.rtms_started
```

Stop events should deactivate the pipeline. The runbook states the diagnosis plainly: if media handling starts before the lifecycle start event, session gating is wrong. Hana's fix is to tie activation of her pipeline to one of those start events and tie deactivation to the stop events.